In a homework help app, the agent declines a request while a background job that gathers reading material is still open. The job's later lookups never appear in the event stream. The developer also wonders whether a student's next message will kill that job.

The app is built on Claude Managed Agents (beta) with async tools, where such jobs are scripts that make the agent's tool calls. When the primary thread stops on a refusal, new calls from scripts fail, and they have no event. They go on failing until the agent gives a response that isn't a refusal.

The student's next message leaves the scripts open, and the agent can read it before they end. If the agent answers that message without refusing, the period in which calls fail because of the refusal is over.